Executive buy-in, sufficient resources and protection against a delayed deployment being seen as a failure are three benefits Anthropic attributes to setting realistic timeline expectations at the start of an AI agent project. The need arises because every stage at a financial institution involves regulatory approvals, risk assessments and stakeholder alignment, unlike industries whose teams can ship and iterate quickly. Anthropic makes this argument in its financial services guide to building autonomous AI agents.